**Q: Do `/desktop` and `claude --desktop` work on Linux?**

They do on Linux desktops, as of Claude Code 2.1.335. Released on December 3, 2026, that version added both forms there: the `/desktop` slash command, which you type inside a Claude Code session, and `claude --desktop`, which you run from your shell.

From the shell:

```
claude --desktop
```

Inside a session:

```
/desktop
```

The release named Linux desktops specifically. If neither form is available on your Linux desktop, run `claude --version` and check whether the installed version is older than 2.1.335.